**Q: I need to dig up a PDF that someone shared in Slack, not the messages around it. How does the Slack plugin search for files?**

File search uses the `content_types="files"` parameter together with a type filter, according to the slack-search skill in the partner-built Slack plugin (anthropics/knowledge-work-plugins). Five type filters are listed: `type:images` for image files, `type:documents` for document files, `type:pdfs` for PDF files, `type:spreadsheets` for spreadsheet files and `type:canvases` for Slack Canvases. The skill's own example combines the parameter, the PDF filter, a keyword and a date filter:

```
content_types="files" type:pdfs budget after:2025-01-01
```